**We alert only on nonzero exits from `axt-verify`. I figured an event missing its log index would fail the run, so that's enough coverage?**

It would not necessarily fail. When the Activity Feed serves an event without `transparency_log_leaf_index`, its position in the Access Transparency transparency log (beta), `axt-verify` reports it as not logged and does not fail the run on it.

A missing index is expected in two cases only: while your organization is not enrolled in Access Transparency, and for events recorded before your organization's log was created. An event dated after the log's creation and within a period when you were enrolled should have an index. The exit status alone won't surface that, so review the not-logged list in the run's summary or in the `--json` output.